# Design note: which tool runner failures to retry in TypeScript

An agent built on the Claude TypeScript SDK's beta tool runner (`client.beta.messages.toolRunner` with `stream: true`) needs a policy that separates errors worth another attempt from errors that end the run. This design sorts them into three groups.

**Rethrown as is.** Instances of `Anthropic.APIError` go straight to the caller.

**Stopped deliberately.** After each turn the loop reads `stop_reason` from `finalMessage()`. The value `schema_enforcement_failed` means that Claude's output never conformed to the schema. It is tested as `(message.stop_reason as string) === "schema_enforcement_failed"` and raised as a custom error class that the catch block refuses to retry.

**Re-issued.** Tool-input JSON that cannot be parsed and a connection lost during the stream both surface as errors outside the `APIError` class. These turns are sent again.

```typescript
class TruncatedToolInput extends Error {}

for (let attempt = 0; ; attempt++) {
  try {
    for await (const messageStream of runner) {
      const message = await messageStream.finalMessage();
      attempt = 0;
      if ((message.stop_reason as string) === "schema_enforcement_failed") {
        throw new TruncatedToolInput("output never matched the schema");
      }
      // other stop_reason checks go here
    }
    break;
  } catch (err) {
    if (err instanceof Anthropic.APIError || err instanceof TruncatedToolInput || attempt >= 2) {
      throw err;
    }
    runner = client.beta.messages.toolRunner({ ...runner.params });
  }
}
```

The variable `runner` is declared with `let` because each retry needs a fresh object; a spent runner cannot be iterated again. Spreading `runner.params` preserves every completed turn and omits the failed one, so finished tools do not execute twice.

The budget counts consecutive failures only. A completed turn zeroes `attempt`, and the error escapes once a failure occurs with `attempt` at 2 or higher.